**Q: I'm new to Claude's thinking settings. I want no thinking up front. Which setting is that, and how do I know if a model takes it?**

The setting is `thinking: {type: "between_tools"}`, which turns off up-front thinking. To check a model, call the Models API, which returns a `capabilities` object per model, and read `thinking.types.between_tools`.

If its `supported` value is `false`, that model rejects `"between_tools"` with a 400 error. If it's `true`, the model accepts the setting, but keep your error handling. The Claude API can still turn down a `"between_tools"` request on other grounds, for example when the request uses an effort level that the model doesn't allow together with `"between_tools"`.